**One of my Claude API calls did something odd and I want to ask support about it. How do I point them to that exact call?**

Send them the value of the `request-id` response header. The Claude API includes this header in its responses, and it holds a globally unique identifier for the request:

```
request-id: req_018EeWyXxfu5pfWkrYcMdjWG
```

Include that value whenever you contact support about a specific request. Logging the header as responses arrive means that you have it available later. If you call Claude through Claude Platform on AWS, you will see two identifiers: the platform adds an AWS request ID in the `x-amzn-requestid` header, alongside the standard `request-id` header and not as a replacement for it.